A customer-facing engineer inherits a stalled rejection and has no idea which documents were already checked. The ncr-writeup skill in Anthropic's Claude for Manufacturing plugin prevents this by having Claude state what it searched whenever a requirement cannot be located, so the next person does not repeat the search. Its illustrative wording for a nonconformance report (NCR) reads:

> "I could not locate a requirement for surface finish on this feature. I searched the 4471-B drawing package (Rev B and Rev C), the internal spec QS-114, and the Example Aerospace flow-down on PO-4471. The drawing calls surface finish on two other features but not this one. Either it is uncontrolled here, or the requirement lives somewhere I cannot see. This NCR is blocked until someone confirms which."

The skill calls that "a complete, honest, useful outcome."